**Where to go to delete or create a Claude API key**

Anyone who needs to remove a suspect Claude API key, or to make a fresh one, does both jobs in the same place. Start by logging into your Claude Console account, then open platform.claude.com/settings/keys. That URL leads to the API keys page, which shows a menu next to each key for deletion and holds the button for creating a new key.